**When an employee is called to testify**

Witness preparation becomes required, and a motion to quash becomes a possibility, when a subpoena seeks testimony from one of the company's employees rather than its files. Counsel also weighs scope, relevance and burden. Anthropic's `subpoena-triage` skill, found in the litigation-legal plugin of the claude-for-legal repository, files this case under the label third-party deposition subpoena and attaches those considerations to it during its classification step.